**Questions and Answers on Adopting Claude Opus 5.5**

*Why does a request with tools return a 400 error on Claude Opus 5.5?*
One cause is the `tool_choice` setting, which controls how the model picks tools. Claude Opus 5.5 responds with a 400 error when the type is `any` or `tool`.

*What should replace those two types?*
Anthropic directs developers to the `auto` type, used together with strict tool use.

*Which toolset does computer use need with Claude Opus 5.5?*
Computer use, in which Claude operates a computer, requires `computer_toolset_20260801` on two platforms: the Claude API and Google Cloud. Anthropic states the requirement for those two.

*Why is Claude Code using Opus when no model was selected?*
The plan may explain it. When Anthropic released Claude Opus 5.5, Opus became the default in Claude Code for Pro plans and for Team Standard plans.

*Did usage limits change with the release?*
Yes. The five-hour usage limits went up on Pro, Max, Team and seat-based Enterprise plans alongside Claude Opus 5.5.

*Are the higher limits and the new default the same change?*
No, they are separate and name different plans. The higher five-hour limits cover Pro, Max, Team and seat-based Enterprise. The Opus default applies within Claude Code and names Pro and Team Standard.